"From gateway" in Claude Code's `/model` picker marks a model found through gateway model discovery, and what else it signals depends on the version. Versions earlier than v2.1.257 showed that text on all discovered models. In v2.1.257 and later it is a fallback for models that arrive without summary text, while supplied text is shown squeezed onto a single line. The gateway provides that text in the `description` field of each `/v1/models` entry.